**A log shipper on the same box can read the token file our SWA setup uses for Claude. What writes that file, and should I care?**

You should care: any process able to read that file can call the Claude API as your workload, and that includes the log shipper. Restrict the file so that only your workload can read it.

The writer is spiffe-helper. In the file-based setup for Idira Secure Workload Access (SWA), it fetches a JWT-SVID (a short-lived token carrying the SPIFFE ID) from the SWA Agent, saves it to the file, and replaces it ahead of expiry. The Anthropic SDK reads the file to obtain an access token through Workload Identity Federation.